A startup's technical founder lets Claude Code work in auto mode, where a classifier evaluates actions, and he wonders how well it notices an attempt to send a large part of his repository somewhere else. Claude Code 2.1.154 improved the auto-mode classifier's detection of data exfiltration, particularly bulk transfers of repository contents.

His co-founder works in VS Code and had not found auto mode among the choices in the mode picker. The same release changed that: in VS Code, auto mode no longer required the bypass-permissions setting in order to appear in the picker. Version 2.1.154 also added a dismissable notice on the VS Code new-session screen that explains auto mode the first time it is active.